The architecture pattern of the Zoom Meeting SDK for Windows has three steps: get a feature's controller, implement an event listener, then register the listener and call methods. The `zoom-meeting-sdk-windows` skill in the partner-built Zoom plugin for Claude says this pattern works for all 35+ features of the SDK. Those it names are audio, video, chat, recording, participants, screen sharing, breakout rooms, webinars, Q&A, polling and whiteboard, followed by "20+ more".